The proxy settings of the Claude Enterprise MCP tunnel stack are five fields: `routes`, `upstream.allowed_ips`, `upstream.tls.ca_file`, `upstream.tls.include_system_cas` and `log_level`. Each dot in those names marks a nested key, so `upstream.tls.ca_file` means `ca_file` inside `tls` inside `upstream`. The fields belong to the stack's own proxy, `mcp-proxy`, and they do not configure a forward proxy. Of the five, `routes` is the only one that must be present. A key that `mcp-proxy` doesn't recognize keeps the proxy from starting.